Hundreds of scanned field notes sit in a folder on Mei's laptop, which runs Ubuntu. She is a geologist with a paid Claude plan who has only ever used Claude in a browser tab, and she wants it to organize those files where they are. Her labmates use Macs and Windows PCs and want the same thing.

Claude Cowork, which executes multi-step tasks for a user, handles file organization, but it has to be used through the Claude Desktop app here. The desktop app is required for Cowork work on local files, desktop applications, or the browser. It is available for macOS, Windows, and Linux. Linux support is in beta and covers Debian and Ubuntu, so Mei's machine is included on beta terms. Each labmate installs the macOS or Windows app and needs a paid Claude plan too.